A storage destination, in customer-owned storage for Enterprise Frontier Safeguards (EFS, in beta), is the entry for your bucket listed under **Storage destinations** on the Data retention page of the Claude Console. Deleting the storage destination of an Amazon S3 bucket that shows as **Draining** ends Anthropic's use of that bucket. **Draining** means that no workspace uses the bucket now, but one did earlier. The delete is permanent and can't be undone.